An engineering manager scrapes Git logs by hand every Friday, trying to work out how much of her team's output passed through Claude Code.

The Claude API's beta List User Activity endpoint, `GET /v1/organizations/analytics/users`, reports this per developer. It requires a Claude Enterprise plan and an API key with the `read:analytics` scope. In each row, `claude_code_metrics.core_metrics` holds five measures:

- `artifacts_created_count`: artifacts created in Claude Code sessions.
- `commit_count`: commits made via Claude Code.
- `distinct_session_count`: distinct Claude Code sessions.
- `lines_of_code`: an object with `added_count` and `removed_count`.
- `pull_request_count`: pull requests created via Claude Code.

To rank her developers by commits, she names that metric in `order_by`, which sorts descending by default.

```bash
curl -G https://api.anthropic.com/v1/organizations/analytics/users \
    -d starting_date=2026-10-05 \
    -d order_by=claude_code_metrics.core_metrics.commit_count \
    -H "Authorization: Bearer $ANTHROPIC_API_KEY"
```